# Questions before depending on an MCP extension

An engineer adding a Model Context Protocol (MCP) extension to a client or server needs to know what can change underneath the code. The answers come from SEP-3392 (Extension Lifecycle, created 2026-09-25), which sorts extensions into Experimental, Beta and Stable stages.

**Does a matching identifier mean that two peers are compatible?**
Not at Experimental or Beta. Those extensions SHOULD favor additive changes such as optional fields or capability flags in the settings object, but a break is possible and leaves the identifier as it was.

**How does my code notice such a break?**
It reads the `revision` string in the extension's settings object, which the extension SHOULD add or increment on a breaking change. Interpret an absent value as the initial revision. If the value is unknown to your implementation, it SHOULD NOT enable the extension.

**What changes at Stable?**
The negotiated core protocol revision decides the behavior. Breaks arrive only in a new extension revision keyed to a core revision, and that revision MUST NOT redefine what an earlier protocol revision already specifies. A second identifier appears only if old and new behavior have to coexist under the same protocol revision.

**Can an early-stage extension be discontinued?**
Yes. An Extension Maintainer MAY withdraw an Experimental or Beta extension, sending it to `specification/archived/`. The Core Maintainers MAY also archive one that has gone six months without a merged change and without Working Group or Interest Group activity.

**Is data from a Stable extension safe to trust?**
Maturity makes no difference here. As SEP-2133 requires, implementers at all stages SHOULD regard extension data received from a peer as untrusted.